# Briefing: CAISey Behaviors That Shape the Plugin's Rules

Several rules in Anthropic's Claude for Financial Advisors plugin respond to particular behaviors of CAISey, the CAIS assistant that Claude queries with the `ask_caisey` tool. The behaviors below are as the plugin's file providers/cais/ask-caisey.md describes them.

**Calls land in the advisor's own history.** A call either opens a thread or continues one in the signed-in advisor's CAISey history, where nothing labels it as coming from Claude. The file responds by having each question read the way the advisor would put it.

**Thread names are unstable, and sometimes absent.** CAISey picks a name itself from the first question and may rename the thread when it is continued. A thread whose first answer looked nothing up stays unnamed, and the advisor sees it as "New Chat", just like an empty chat. Claude is therefore told to name the subject in every opening question and never to find a thread by its name.

**A bare name is searched among households.** When the subject is an account and the word "account" is missing, CAISey looks through its households for the name and finds none. The fix is to add the word after the name, for example "the Vasquez Family Revocable Trust account".

**"Families" has been misread.** CAISey has treated a holder question phrased around "families" as a question about the fund alone. The file fixes the wording as "Which of my clients hold a position in {fund}?", with the fund's name in place of `{fund}`. The question always says "my clients" and never "families".